Mapping Opus versions to Amazon Bedrock ARNs in Claude Code does not break an allowlist that names the family alias. An entry like `"opus"` still matches after the mapping is added. The reason is which ID gets checked: Claude Code compares the allowlist with the Anthropic model ID, which is the key side of `modelOverrides`, and leaves the override value out of the comparison. The allowlist in question is the `availableModels` setting.